**Growing the assistant message with each pause**

Every time a long Claude API turn pauses, the application's assistant message gains the newly completed blocks, and the latest token replaces the previous one in `resumption`. The rest of the request stays the same. Rounds continue until a response reports `stop_reason` `end_turn`, and several of them may be needed when `max_tokens` or the server timeout is small relative to the output. This cycle is the manual loop for Resumable Messages, which is in beta.